**Approving bash commands from inside a chat**

Some chat apps should let the user allow or deny a shell command before an agent executes it. Anthropic has a runnable example of this pattern for Claude Managed Agents, a beta feature of Claude Platform: ahead of every bash command, an Allow/Deny gate appears inline in the conversation. The example is a spreadsheet analyst known as the assistant-ui quickstart, after the chat framework whose primitives it uses. Developers can find it at `managed-agents/assistant-ui` in `anthropics/claude-quickstarts` on GitHub.